**Four kinds of catalyst compared**

The `catalyst-calendar` skill, in the equity-research plugin of Anthropic's anthropics/financial-services GitHub repository, sorts upcoming market-moving events (catalysts) into four categories. Two are tied to a single company, and two reach across a sector or the whole market.

| Category | What the skill tracks |
|---|---|
| Earnings and financial | Quarterly earnings date and time (pre- or post-market); annual shareholder meeting; investor or analyst day; capital markets day; debt maturity or refinancing dates |
| Corporate | Product launches or announcements; FDA approvals and regulatory decisions; contract renewals or expirations; M&A milestones; management transitions; insider trading windows |
| Industry | Major conferences; trade shows and expos; regulatory comment periods or rulings; industry data releases |
| Macro | Fed meetings; jobs report, CPI and GDP releases; central bank decisions; geopolitical events with market impact |

Several entries carry finer detail. Under corporate events, M&A milestones mean close dates and regulatory approvals, and lockup expirations are the example given for insider trading windows. For conferences, the skill records both the dates and which companies are presenting, while monthly sales and traffic illustrate industry data releases. Fed meetings are tracked by FOMC dates, the meeting dates of the Federal Open Market Committee, and the ECB and BOJ are named as examples of central banks whose decisions count.

Regulation appears in more than one place. An FDA approval or other regulatory decision is listed among corporate events, and so is the regulatory approval of a merger. A regulatory comment period or ruling is listed among industry events.